**Q: New to cursors here. I fetched the first batch of my org's Claude API keys. What exactly do I send to get the next batch, and how would I go back?**

Use the IDs that the response hands you. On List API Keys (`GET /v1/organizations/api_keys`, in the beta organization part of the Claude API), each response includes `last_id` and `first_id`, the last and first IDs in its `data` list.

To move forward, send `last_id` as the `after_id` query parameter. To move back, send `first_id` as `before_id`.

```bash
# next page
curl "https://api.anthropic.com/v1/organizations/api_keys?after_id=$LAST_ID" \
    -H "Authorization: Bearer $ANTHROPIC_API_KEY"

# previous page
curl "https://api.anthropic.com/v1/organizations/api_keys?before_id=$FIRST_ID" \
    -H "Authorization: Bearer $ANTHROPIC_API_KEY"
```

Here `$LAST_ID` and `$FIRST_ID` hold the values from your previous response. Keep going while `has_more` is `true`; once it is `false`, nothing remains in that direction.